Extended conversations with Claude keep the context of a build. Claude maintains design decisions and technical context as the work goes on, so a tenth iteration of an interactive tool still reflects the original aesthetic requirements, the technical constraints and every refinement made in between. This lets you plan for sustained, iterative building sessions, with no need to specify everything in the first prompt.